"We never edit history," says the developer of a tabletop game master bot on Claude Mythos 5.2, but its earlier reasoning keeps disappearing. A closer look shows two indirect changes. The bot injects "stay in character" into each new turn and strips it from older ones. It also converts messages into its own storage classes and back, losing some fields.

Claude Mythos 5.2 has preserved thinking: the Claude API requires the resent conversation to match what each `thinking` block's `signature` recorded, including every earlier message. A per-turn reminder injected and then stripped alters those messages. So does a lossy round trip through the app's own message types. Each leads to lost reasoning after the edit point (`drop_block`) or a failed request (`error`).

The bot should leave sent reminders in place and store messages so that they come back without loss.